**Troubleshooting membership changes on Claude Team and Enterprise plans**

**Symptom: a new hire says their invitation no longer works.**
Email invitations expire 21 days after they're sent. Go to Organization settings > Members, open the "Pending" tab, find the person, and select the option to resend the invite.

**Symptom: you hesitate to invite a colleague because their work email already has a personal Claude account.**
Send the invitation as usual. Once the colleague joins, the personal account and the Team or Enterprise account exist side by side.

**Symptom: the colleague joined but is still looking at their personal account.**
Have them click their initials or name in the lower left corner. The menu there toggles between the two accounts.

**Symptom: the colleague expects everything from the personal account to carry over, or asks whether it must be closed.**
Not everything moves from the personal account to the organization. They may close the personal account or hold on to both, with one exception: keeping both isn't possible if the organization has claimed their account.

**Symptom: you want to add a second Primary Owner.**
Each organization is limited to a single Primary Owner, so the role can only be handed over. The person who holds it now clicks the Role dropdown next to the intended user, picks "Primary Owner," and types that user's email address in the modal to confirm. Completing these steps moves the role to the other user.